After applying a sample agent configuration, a junior developer is about to pass the whole working folder, including the files Terraform produced, to a teammate. He pauses to ask what those files reveal. The examples README of the Anthropic Terraform provider (anthropics/terraform-provider-anthropic) gives a direct warning: "State and saved plans contain your configuration in plain text."

The warning covers two things: Terraform state and saved plans. Because both hold the configuration as plain text, whoever can open them can read it. The warning appears with the general instructions for running an example, right after the `terraform init` and `terraform apply` steps, and isn't tied to one particular example.

For what to do about it, the README points to guidance titled "Keep state and plans safe". The developer reads that guidance before deciding what to hand over.